A clinical professor knows he filled in his clinic's settings before, but his completed file sits in a cache folder and the config folder has no such file. The cold-start-interview skill of the legal-clinic plugin, in Anthropic's claude-for-legal repository, includes a migration step for this. It applies when a populated CLAUDE.md, meaning one with no `[PLACEHOLDER]` markers, exists in the cache location but not at the config path.

```
~/.claude/plugins/cache/claude-for-legal/legal-clinic/*/CLAUDE.md
~/.claude/plugins/config/claude-for-legal/legal-clinic/CLAUDE.md
```

The first line is the cache location and the second is the config path. When he runs `/legal-clinic:cold-start-interview` under those conditions, the skill tells Claude to copy the file to the config path and show him what was migrated.